You can hand Claude a long, multi-step browser task and move to another tab to focus on other work, and the task carries on as long as Chrome is open. Turning on notifications means you're alerted at two moments: when Claude needs your permission and when it has finished. Claude in Chrome, the Google Chrome extension on paid Claude plans, calls this capability background workflows.